**Tracing a self-hosted Claude Code session to its origin, environment and runner**

To learn where a session in a self-hosted environment was started from, read `client.platform` in Claude Code's OpenTelemetry export. It is included on self-hosted sessions from v2.1.345 and reports values like `scheduled_trigger`, `web_claude_ai` or `unknown`. From v2.1.341, two more attributes show where the session ran. An environment ID of the form `ccpool_...` arrives, when available, as `ccr.environment.id`. The runner that handled the session arrives as `ccr.runner.id`, which depends on `OTEL_METRICS_INCLUDE_SESSION_ID`, a variable that is true by default.